A team at a payments startup wants an automated reviewer for pull requests. Their prototype pastes "act like a senior reviewer" at the top of every message, and the line sometimes gets dropped when a new code path sends the request.

In Claude Managed Agents, a standing instruction like this belongs on the agent, the persistent object that holds the model, system prompt and tools. The TypeScript SDK takes it in the `system` field of `client.beta.agents.create`, a call in the beta namespace:

```typescript
const agent = await client.beta.agents.create({
  name: "Code Reviewer",
  model: "claude-opus-5-6",
  system: "You are a senior code reviewer.",
  tools: [{
    type: "agent_toolset_20260401",
    default_config: { enabled: true, permission_policy: { type: "auto" } },
    configs: [
      { name: "web_fetch", enabled: false },
      { name: "web_search", enabled: false },
    ],
  }],
});
```

The team runs this once during setup, stores `agent.id`, and passes it to each later `sessions.create` call.